# Decision Guide: What report-pack Does With the Data It Has

The report-pack skill in Anthropic's Small Business plugin answers requests such as "send me the usual report," "run my report pack," "set this up to come every Monday" and "I want these numbers on a schedule," as well as requests for a report pack or for weekly or monthly numbers. It uses the `report-builder` skill to produce the pack. The state of the owner's data decides how a run proceeds.

**Only one data source is connected.** The run goes ahead, since the skill works on any single connected source.

**The owner uploads a file.** A CSV or an XLSX can supply the whole report.

**No connectors exist at all.** The CSV path becomes the pack. Claude asks for the export once, runs the identical report from the file and keeps the cadence.

**A source is down on a scheduled run.** The pack still ships. `report-builder` marks the affected metric "n/a" and names the source that failed. The skill tells Claude never to skip a scheduled delivery because data was incomplete, and it gives a reason: a pack with one gap and a note is useful, whereas a silent Monday reads as the plugin being broken, and the owner stops expecting the report.

**A question for the owner comes up on a scheduled run.** Claude does not ask it. Every scheduled run repeats Steps 1 through 3, which are the report pack, the `business-pulse` context snapshot and the single delivery, with no questions, no re-confirmation and no cadence offer. In the skill's words, "A scheduled report that asks the owner anything has stopped being scheduled."